# Decision guide: organization-wide controls in Claude Code 2.1.259 and 2.1.260

An administrator who manages Claude Code for a company has several controls with similar names. Start from the goal.

**You want every user to have a particular MCP server.** MCP servers connect Claude to outside tools. Use `managedMcpServers`, a managed setting added in Claude Code 2.1.259 (September 2, 2026). It provides HTTP/SSE MCP servers to every user, and its entries have the same shape as those in `.mcp.json`. It is the wrong choice for a server that launches from a command, because entries that name a command to run are skipped.

**You want to limit the servers that users add themselves.** Use `allowedMcpServers`. Version 2.1.259 narrowed it to govern only servers that users add.

**You want a server from `managed-mcp.json` to stay off.** Use `deniedMcpServers`. After the 2.1.259 change, a literal `managed-mcp.json` server that the allowlist used to filter out loads on upgrade, so leaving it off the allowlist is not enough.

**You want to distribute shared instructions.** A managed CLAUDE.md, delivered as `claudeMd` in server-managed settings, stopped triggering the security approval dialog in Claude Code 2.1.260 (September 3, 2026). The exemption was narrow: hooks, shell-command, sandbox and unsafe `env` settings still required approval.

**You want to turn off browser control.** Use the organization's Claude in Chrome admin setting, which Claude Code 2.1.260 began to follow. When an admin turns it off, three things are unavailable: the `--chrome` flag, the `/chrome` command and the browser tools.

To see which of these behaviors a machine has, check its installed version:

```bash
claude --version
```